Running a Claude agent session in a cloud environment depends on one required beta header, since Claude Managed Agents cloud sandboxes are in beta on every model. A Python SDK call that starts a session by passing an agent ID and an environment ID looks like this:

```python
session = client.beta.sessions.create(
    agent=agent.id,
    environment_id=environment.id,
)
```

The beta header that cloud environments require is `managed-agents-2026-04-01`.